The dashboard for a language-tutoring app estimates spend by multiplying reused prompt tokens by one tenth of the input price. After the team moved some lessons to a different Claude model, the estimates ran higher than the actual bill.

The cause is that cache reads, the tokens that prompt caching serves from a stored prefix, have no single price across models. The multiplier on the base input price falls into three groups:

* 0.025x on Claude Fable 5.2, Claude Mythos 5.2, Claude Fable 5.1 and Claude Mythos 5.1
* 0.05x on Claude Opus 5.6, Claude Opus 5.5, Claude Sonnet 5.6 and Claude Sonnet 5.5
* 0.1x, the standard rate, on all other models

Claude Sonnet 5 and Claude Sonnet 5.5 both charge $2 per million base input tokens, yet a cache read costs $0.20 per million on the first and $0.10 on the second. The dashboard needs a per-model lookup.